A developer tells the workspace admin that yesterday's coding work with Claude is missing from his view. The admin wants to find out whether it was removed rather than simply overlooked.

The Compliance API activity feed is the place to check. The `ccr_session_deleted` activity records that a Claude Code session was deleted, where a session is one coding interaction with Claude. Its `session_id` field, with values like "cse_01HX...", identifies the deleted session.

```
GET /v1/compliance/activities?activity_types[]=ccr_session_deleted
```

The admin looks for an activity whose `session_id` matches the missing session, then reads `actor` and the optional `created_at` on it. The `activity_types[]` filter cannot be combined with `exclude_activity_types[]`. Before concluding that there is no match, the admin pages until `has_more` is `false`, because a page can hold fewer than `limit` activities while more remain.